**Claude Pro subscriber. Do Anthropic employees all get the same level of system access?**

No. Anthropic bases its employees' access to systems on the least privilege principle. That security term means a person receives only the access that their work requires, instead of broad access by default. Anthropic lists it as one of its organizational security measures for protecting the data of consumer users, meaning people on plans such as Claude Free, Pro and Max, including when accounts on those plans use Claude Code. It appears next to measures such as annual security and privacy training for all employees and regular security assessments.